**Q: Cheapest model and effort combo that didn't miss anything in the Claude cost cookbook?**

Sonnet at medium effort with auto caching on. In the saved run of the Claude Cookbook notebook "Cost Optimization on the Claude API" (August 9, 2026), it was the lowest-cost configuration in the sweep of models and effort levels to pass all 10 insurance claims. Its two trials cost $0.0500 and $0.0494 per task, or $500 and $494 per 10,000 tasks. The baseline, Opus at high effort without prompt caching, cost $2,906 per 10,000 for the same 10/10.

Agent loops are nondeterministic, so your run may pick a different winner. For a production workload, run enough trials that adjacent configurations stop trading places between runs.